**Q: Can I have students write client letters themselves while Claude drafts the file memos? How is that stored?**

Yes. A practice-area guide in the legal-clinic plugin (anthropics/claude-for-legal) holds a default pedagogy posture plus per-document overrides. Postures are assist (the skill drafts), guide (the skill structures) and teach (students draft). The skills read `pedagogy_posture_default: assist | guide | teach` and three overrides: `pedagogy_posture_client_letter`, `pedagogy_posture_memo` and `pedagogy_posture_draft`. Your setup could look like this:

```
pedagogy_posture_default: guide
pedagogy_posture_client_letter: teach
pedagogy_posture_memo: assist
```

If you name a document type the skills don't currently have, `/legal-clinic:build-guide` records the intended posture in a `pedagogy_posture_other:` block with a note, so future skills can read it.